**Q: I wrapped `call_tool` in try/except in my Python MCP client, so tool failures are covered, right?**

Not fully. In the Python SDK for the Model Context Protocol (MCP), a failing tool returns a result rather than raising an exception, so your `except` block never sees that failure. Check `result.is_error` after each call. The MCP tutorial's Python client passes the flag to Claude inside the tool result:

```python
"is_error": bool(result.is_error),
```

Keep the try/except too. If the call doesn't go through, for example because the server rejects it or the connection closes, `call_tool` raises an `MCPError`. The tutorial client sends both kinds back to Claude as failed tool results. A result that doesn't match the tool's output schema raises a different error, which ends the query and is shown to the user.